**Design note: what becomes permanent in a Claude API external key config**

Tooling built around `POST /v1/organizations/external_keys` should treat two parts of a CMEK (customer-managed encryption key) config as fixed, each from a different moment.

*The user profile binding is fixed at creation.* A user profile represents one of your customers, and `user_profile_id` ties a customer's key to that customer's profile. The binding can never be altered, and it limits attachment to Workspaces that share the same user profile. The profile must also be valid: when a request depends on a profile that is missing from the organization or inactive, whether named by ID or through a bound resource like an External Key, the API answers HTTP 400 with `error.details.error_code` set to `user_profile_not_found`.

*The provider fields are fixed at first reference.* Configs are scoped to the organization, and Workspaces attach to them. After a single Workspace references a config, its provider fields are effectively immutable. Existing encrypted data depends on that config for decryption.

The `attachment` field of the `ExternalKey` object reports whether any Workspace uses the config to encrypt its data:

```json
"attachment": { "type": "attached" }
```

The alternative value is `"unattached"`. Live Workspaces count toward attachment, and so do archived ones, since an archived Workspace's data remains encrypted under the config. Deleted Workspaces are excluded. A cleanup job therefore can't assume that archiving a Workspace frees its key config. The encryption path uses a config only while it is attached. An `unattached` config is inert, and it can be deleted.